**Post-incident review: a week without Inference hooks inspection**

*Background.* Our Claude Enterprise organization uses Inference hooks, which hold prompts and tool calls (the default scope) until our AI security server returns an allow or deny verdict. We had been enforcing, meaning **Enforce verdicts** was on and **Mode** was **Block the request**, so a deny blocked the request.

*What happened.* While reviewing settings in claude.ai, an Owner went to **Organization settings** > **Data and privacy**, turned off **Allow for your organization** in the **Inference hooks** section, and then turned it on again, expecting the earlier configuration to resume inspecting.

*Cause.* Turning on **Allow for your organization** unlocks the settings page (breadcrumb **Data and privacy / Inference hooks**) and always forces **Enforce verdicts** off, even for a configuration that had enforcement on before. In that state Claude never contacts the server and inspects nothing.

*Ruled out.* We first suspected **Shadow mode**. It didn't fit the evidence: in that mode, with **Enforce verdicts** on, the server still receives content and returns verdicts, and only the blocking is absent. Our server had received nothing at all. We also considered a missing endpoint. Until an endpoint is saved, the page warns that prompts aren't being inspected yet and keeps **Enforce verdicts** off with a **Requires endpoint** badge. No such badge was showing.

*Fix.* The Owner turned **Enforce verdicts** back on and checked that **Mode** was **Block the request**.

*Follow-up.* Whoever turns on **Allow for your organization** must next open the Inference hooks settings page and confirm two values. **Enforce verdicts** must be on, and **Mode** must be **Allow the request** or **Block the request**, the only two options under which a deny blocks anything.